**Q: We archived the last workspace attached to our External Storage bucket, and the compliance feed now shows `org_external_storage_draining`. Does that mean the bucket is being wiped?**

No. In the Compliance API's activity feed (`GET /v1/compliance/activities`), `org_external_storage_draining` means that a workspace update or archive detached the External Storage and left no workspace using it. External Storage is a bucket that your organization owns and has registered. Once the detach takes effect, no new data goes to the bucket, and the data already there is kept until it expires.

An update to the External Storage is logged under a different type, `org_external_storage_updated`. You can fetch both:

```http
GET /v1/compliance/activities?activity_types[]=org_external_storage_draining&activity_types[]=org_external_storage_updated
```